Only the primary metric appears in the lite report of a `/claude-api hillclimb` run, the loop that improves a Claude-powered app against a fixed eval. The guardrail columns, the perf (performance) columns, `$/run` and `spend` are absent from it. For that reason, a run that uses the lite report pastes the markdown status table under each round's one-line headline in chat, since that table is what carries the columns the lite report leaves out.